**Channel sessions and one-to-one DMs in Claude Tag**

A channel session in Claude Tag, the unit of work behind a conversation in a Slack channel, uses the Claude Tag connectors that apply to its channel. Connectors are services an Owner or a Claude Tag admin adds, with credentials belonging to the agent identity. A one-to-one DM with Claude works differently and uses the user's own account instead.